Saying "quiz me on cards", "make flashcards from" or "drill flashcards" signals a wish to memorize rules, and in Anthropic's law-student plugin those phrases, or that wish in general, are the cue for one particular skill. It accepts a subject and then a choice among five flags, written as `[subject] [--generate | --drill | --review | --stats | --session <n>]`. That skill is flashcards, found in the anthropics/claude-for-legal repository on GitHub.